"Will I have to strip anything out of the response?" asks a developer whose florist's shop prints a one-line greeting on each bouquet card. Claude Sonnet 5.5 writes the line, and the request offers it no tools. He has set `thinking.type` to `"between_tools"` on the Messages API so that Claude skips up-front reasoning, but he has read that progress updates still arrive as thinking blocks under that value.

His case is simple: a Claude Sonnet 5.5 request with `"between_tools"` and no tools returns only text. The model accepts this value at `high` effort or lower. With the Python SDK:

```python
client = anthropic.Anthropic()

response = client.messages.create(
    model="claude-sonnet-5-5",
    max_tokens=1024,
    thinking={"type": "between_tools"},
    messages=[{"role": "user", "content": "Write a one-line birthday greeting."}],
)
```

If he later adds tools, the text-only result is no longer promised.